**Q: If I run the claude-for-legal `/regulatory-legal:comments` command with no arguments, I get a deadline overview grouped by urgency, right?**

That's right. The default view of the regulatory-legal plugin's `comments` skill is a dated "Comment Period Tracker" for NPRMs (notices of proposed rulemaking), in three parts:

- **Deadline in <14 days:** a table with ID, Regulation, Deadline, Days left, Decision and Owner.
- **Open (>14 days):** the same table for periods with more time left.
- **Recently decided:** ID, Regulation, Decision and Rationale.

A closing line gives two counts, the total open and the number undecided with a deadline under 30 days:

```markdown
**Total open:** [N]  **Undecided with deadline <30 days:** [N]
```